**Cited pages as images: the `render_citation_page` tool**

Anthropic's Claude for Financial Advisors plugin separates two activities involving CAIS, one of the providers it has rules for. The first is an ordinary read of CAIS. A read never displays a cited page. It carries each citation and the session link, which points to the CAISey thread the citation came from, into what it returns, and the document then carries both. The second activity begins when the advisor asks to see the source of something the document cites to CAIS. The file `providers/cais/cited-pages.md`, titled "Showing a page CAISey cited", governs that case.

The tool for it is `render_citation_page`, which Claude calls with a `session_id` and a `citation_id`. CAISey is asked nothing by this call, and no thread is opened.

The cited pages come back as images. The result holds a `pages` list, and every entry in the list has two fields: `page_num`, and `image_base64`, which holds a JPEG. These entries can be very large. The plugin records that one page has run to about two million characters, which is more than a client may pass on whole.

That size bears on how a page may be saved. The plugin allows Claude to save a page only with a tool that writes the file from the result itself. Retyping the contents of `image_base64` is forbidden, for two stated reasons: a retyped copy comes out corrupt, and a page can reach two million characters.